A developer adding Claude API calls to a warehouse inventory assistant wants a fresh identity token to sit at one predictable file path. SPIRE Agent is running and the workload is registered, so only the fetching remains.

For Workload Identity Federation, spiffe-helper does this job. It is a sidecar utility that fetches a JWT-SVID, SPIFFE's signed identity token, from the agent and refetches it before expiry. Its `helper.conf` looks like this:

```text
agent_address = "/run/spire/sockets/agent.sock"
# The JWT-SVID file is written under cert_dir
cert_dir      = "/var/run/secrets/anthropic.com"
daemon_mode   = true

jwt_svids = [{
    jwt_audience       = "https://api.anthropic.com"
    jwt_svid_file_name = "token"
}]
```

`agent_address` names the SPIRE Agent socket. Despite its name, `cert_dir` is also the directory for the JWT-SVID file, so the token lands at `/var/run/secrets/anthropic.com/token`. The `jwt_audience` value is always `https://api.anthropic.com` for Anthropic federation.